Inference geo and workspace geo are the two data residency controls on Claude Platform. Inference geo decides where a Claude model runs inference. It is chosen request by request with the `inference_geo` API parameter, or it comes from a default set for the workspace. Workspace geo decides where data is stored at rest and where endpoint processing takes place. The two are independent, so choosing a value for one does not set the other. The `inference_geo` parameter works on Claude 4.6 and later models.